A separate reflection program, meaning a small Java program compiled and run only to list the members of Anthropic Java SDK classes, is a poor way to discover names for Claude API code. Its first build is slow, slow enough that many environments move it to the background and leave the developer polling for a result. The better route is to look names up with `jar tf` or `javap`, write the real code with them, and compile. Any wrong member shows up as a `cannot find symbol` error.